Claude Fable 5.2's list prices sit below Claude Fable 5.1's launch prices for every kind of token. All figures are USD per million tokens.

| Token type | Claude Fable 5.2 (list) | Claude Fable 5.1 (launch) |
| --- | --- | --- |
| Input | $8 | $10 |
| 5-minute cache write | $10 | $12.50 |
| 1-hour cache write | $16 | $20 |
| Cache read | $0.20 | $0.25 |
| Output | $40 | $50 |

The cache read prices belong to these two models only, since the price of a prompt cache read differs by model.